**Model fields on `SessionStart`, `PreModelSwitch` and `PostModelSwitch`**

`SessionStart`, `PreModelSwitch` and `PostModelSwitch` are Claude Code hook events, points in the lifecycle at which user-defined handlers run, and they report models differently in their JSON input. `SessionStart` hooks can receive a `model` field. `PreModelSwitch` hooks, which run before a requested model switch, and `PostModelSwitch` hooks, which run after the session's model changes, receive `from_model` and `to_model` instead. Use a `PostModelSwitch` hook to follow the model as it changes during a session.